The Box plugin for Claude Code gives users access to Box AI, according to the plugin's listing in the Claude plugin marketplace. The listing names three uses for Box AI in this setting: answering questions, summarizing documents, and extracting data. Each of these is applied to the user's Box content from within Claude Code.